Kwame is a biologist who writes Ruby scripts to tidy lab data. Too often he discovers a typo only when a script refuses to run, and a colleague keeps noting that his code breaks the group's style rules. He would like both kinds of problem pointed out where they occur.

That is what the analysis features of the Ruby LSP plugin for Claude Code do: they surface syntax errors and linting violations inline. A syntax error is code that breaks the grammar of the language. A linting violation is code that a rule-checking tool flags. Inline means the report appears at the code in question. The plugin integrates the Ruby Language Server into Claude Code, and Kwame's `.rb` scripts are among the file types that it supports.